Before wiring anything into her app, Sofia wants a one-line check from the terminal to confirm she can see her workspace's dreams with the API key stored in her shell.

A single curl call to the Claude API's beta List Dreams endpoint does it. The request goes to `https://api.anthropic.com/v1/dreams`, sends the API version and the dreaming beta header, and passes the key as a bearer token:

```bash
curl https://api.anthropic.com/v1/dreams \
    -H 'anthropic-version: 2026-10-21' \
    -H 'anthropic-beta: dreaming-2026-04-21' \
    -H "Authorization: Bearer $ANTHROPIC_API_KEY"
```

Because no query parameters are set, Sofia gets the first page with up to 20 dreams, newest first, and archived dreams are excluded.